When a customer is at risk and an incorrect reply could exacerbate the situation, Claude should escalate or verify instead of answering directly. It should do likewise if its sources conflict, if the answer demands specialized expertise it does not have, or if the reply might create expectations or set a precedent. These conditions are among the escalation triggers in the `/customer-research` skill, which is part of the customer-support plugin in Anthropic's knowledge-work-plugins repository.